A startup founder watching her agent's costs wondered which was the heavier event: dropping a batch of old screenshots, or having the server rewrite the whole history as a summary.

The README of Anthropic's computer-use-best-practices quickstart, in the claude-quickstarts repository, calls server-side summarization the more expensive one. It amounts to a full extra API turn: the entire conversation goes in and a multi-paragraph summary comes out. The turn after it starts with a cold cache, because the prefix is brand new. An interval-prune rollover, the moment when the kept-image count drops back to its minimum, only re-processes the suffix that changed and produces no output tokens.

The README adds a caveat. Pruning is much faster and cheaper in the short run, but it may cost more across many future turns. Image pruning never deletes user or assistant messages, and those can accumulate over time.